A keyword search over a tabletop campaign assistant's saved lore finds nothing, even for "dragon". The search code fetches every entry the agent stored, yet it receives paths and sizes without any text.

The lore sits in a Claude Managed Agents memory store, a public-beta collection of text files that persists across sessions (header `agent-memory-2026-07-22`, set by the SDK). A plain `client.beta.memory_stores.memories.list` call uses the default `view="basic"`, which returns metadata only. Passing `view="full"` adds `content` to each item. The corrected Python loop:

```python
for m in client.beta.memory_stores.memories.list(store.id, path_prefix="/", view="full"):
    if m.type == "memory" and "dragon" in m.content:
        print(m.path)
```

The `type` check matters because a listing can also hold `memory_prefix` entries, directory-like nodes that have just a `path`. Reading one memory with `retrieve` behaves differently: its default is already `view="full"`.